REVIEW.md in the anthropics/anthropic-cli repository, which holds the `ant` CLI, names several pull request (PR) problems that reviewers report as Important, as well as functional bugs. One is a violation of the repository's `CLAUDE.md`, and the reviewer must quote the rule that was broken. A second is a new public name, parameter or option that the PR description does not list. A third is a behavior change that still applies when the PR's feature is switched off.